Ravi is writing a cleanup tool for his fintech team's Claude Enterprise organization and wants each log line to record which Plugin was actually removed. He needs to know what a successful reply looks like so he can parse it.

When the Plugins API's Delete Plugin endpoint, `DELETE /v1/organizations/plugins/{plugin_id}`, succeeds, it responds with HTTP 200 and a `BetaDeletedPlugin` object. An example body:

```json
{
  "id": "plugin_01JyHfbRkZvD1gW7oTqXc3Ne",
  "plugin_id": "plugin_01JyHfbRkZvD1gW7oTqXc3Ne",
  "type": "plugin_deleted"
}
```

In this example `id` and `plugin_id` hold the same `plugin_`-prefixed value, and `type` is `plugin_deleted`. Ravi's tool can check for status 200, then write `plugin_id` to the log. At that point the Plugin and every version it held have been permanently deleted.